Before trying any AI shopping help, Farida, a retired schoolteacher in Hyderabad, has one practical question: once she has picked a kurta she likes, where does the payment actually happen?

For Shop by Razorpay, a listing on the Claude marketplace for shopping at Indian brands, the answer is Razorpay's hosted checkout pages. Razorpay's listing describes four things a user can do: browse products, compare them, add them to a cart, and check out. The last step is completed via checkout pages that Razorpay hosts, and Razorpay describes those pages as secure.

So Farida can look through kurtas, weigh one against another, and put her choice in the cart with Shop by Razorpay, then finish the purchase on Razorpay's hosted checkout page. She gets started through the listing's "Add to Claude" link.